A developer of a recipe-scaling assistant built on Claude rewrote the system prompt, tried six recipes by hand and thought the answers looked better. She wants stronger evidence before deploying.

What she needs is a runnable eval: a script or test file that measures the app against a fixed set of examples. For a Claude-powered app, it does five things:

1. Load the inputs.
2. Run the app against each input.
3. Grade each output.
4. Write per-case results to disk.
5. Print a summary line with the headline score and a confidence interval.

The confidence interval matters because it lets her tell signal from noise. When the old and new prompts produce slightly different scores, the interval helps her judge whether the gap reflects the rewrite or ordinary variation.